`metadata` is an optional body parameter of the Claude API's beta Create User Profile endpoint (`POST /v1/user_profiles`). It attaches free-form key-value data to the new profile as a map of strings. The map can hold at most 16 keys. Each key can be up to 64 characters, each value up to 512 characters, and every value must be a non-empty string.

```json
{
  "metadata": {
    "plan": "team",
    "signup_channel": "web"
  }
}
```